Support staff at a helpdesk-automation company keep receiving tickets that quote `user_profile_already_linked`, and they give everyone the same advice, which works only part of the time. The engineer wants to route these tickets properly.

In Claude Platform OAuth linked billing, a beta feature on the Claude API, this code has two causes. Both involve a connection, the record tying a customer's Claude organization to one of the app's user profiles. The opening words of `error_description` tell them apart:

| `error_description` starts with | Meaning |
| --- | --- |
| `This organization already has an active connection` | The organization is connected through another of the app's profiles. |
| `This user profile already has an active connection` | The profile that was sent is connected to another organization. |

Logging the description along with the code lets staff see whether the organization or the profile is the side already in use.